**Any quick rule for deciding whether a line stays in my SKILL.md?**

Ask this about each piece of content in the Agent Skill: "Would the agent get this wrong without this instruction?" A "no" means the line should go. When you can't tell, test it and find out instead of guessing. The same reasoning extends to the skill as a whole. If the agent already handles the entire task well with no skill at all, the skill may not be adding value, so check how the agent performs without it.